`--register-ca` on the Docker Compose `setup` service of a Claude Enterprise MCP tunnel shows that no certificate was supplied and that setup created the certificate authority (CA). The flag `--ca-dir` shows a supplied CA and key, while an install with a supplied server certificate has neither flag. Helm values carry the same information differently: `caSecret` stands for your own CA and key, `serverCertSecret` for your own server certificate, and the absence of both for a setup-created CA.